**Runbook: check a team's workspace overrides before a launch**

Use this procedure when a team asks whether its workspace has rate limits of its own. It relies on Claude Platform's Rate Limits API and the Python SDK, with an Admin API key in `ANTHROPIC_API_KEY`. A workspace key will not authenticate these calls.

1. **Get the workspace ID.** Open Workspaces in the Claude Console (`platform.claude.com/settings/workspaces`) or call the List Workspaces endpoint. If the team works in the default workspace, List Workspaces shows it only with `include_default=true`.

2. **List the overrides.** The ID goes in as the positional argument, and the loop pulls additional pages as needed.

```python
client = anthropic.Anthropic()

rate_limits = client.organization.workspaces.rate_limits.list(
    "wrkspc_01JwQvzr7rXLA5AGx3HKfFUJ"
)

for entry in rate_limits:
    print(entry.group.type, entry.models)
    for limit in entry.limits:
        print(f"  {limit.type}: {limit.value} (org: {limit.org_limit})")
```

3. **Compare with the organization.** Each returned limiter has four fields, for example `{"type": "requests_per_minute", "value": 1000, "org_limit": 4000, "source": {"type": "workspace"}}`. `org_limit` gives the organization's value for that limiter, so no second call is needed for this comparison. Expect `null` there (`None` in Python) if the organization has no configured limit of that type, and guard any arithmetic accordingly. `source` confirms that the value is stored on the workspace.

4. **Decide whether overrides are enough.** The call in step 2 reads `/v1/organizations/workspaces/{workspace_id}/rate_limits` in its default mode, which covers overrides only. If the team also wants the values inherited from the organization, repeat the request with `include_inherited=true`, written `include_inherited=True` in Python.